A legal drafting tool turns on a beta option only for its long contract-generation request. Follow-up questions go through a simpler code path that sets no beta options. After one contract is refused midway and completed by another model, the developer wonders whether those follow-ups can stay as they are.

They need one change. The long request enables Resumable Messages, a beta feature of the Claude API, and after a fallback the later requests must keep its beta header, `resumption-2026-10-08`. This holds whether the other model took over through a retry with the resumption token or through server-side fallback.

The follow-up path should therefore send `resumption-2026-10-08` too. Its `messages` should include every complete block as received, including the `fallback` block that marks where the second model took over the contract.